**We have a contract that's been amended several times, and I've lost track of what one clause says now compared with the original. Can the Commercial Legal plugin for Claude follow just that clause?**

Yes, amendment-history is the part of the Commercial Legal plugin that does this. It traces how a contract has changed across its base agreement and all of its amendments. There are two possible outputs. One is a summary of all changes over time, which covers the contract as a whole. The other is a provision trace, which follows one specific clause through the base agreement and the amendments. Since your question is about a single clause, the provision trace from amendment-history is the output that fits.